An accepted Model Context Protocol extension can ship an update whenever it is ready, since it is independent of the core protocol and needs no further Core Maintainer review. One firm limit applies: the design of the change MUST take backwards compatibility into account. Reviewing and accepting the change falls to the maintainers of the extension's repository, who SHOULD coordinate with the relevant working groups. SEP-2133, created 2025-01-21 and now Final, describes these rules under the name Iteration.